Marta's draft checklist for replacing her retailer's login service opens with "disconnect the old one." She wants to confirm the order before touching Claude.

For a Claude or Claude Console organization that already has single sign-on (SSO), switching the identity provider (IdP) follows seven steps. SCIM is the sync through which the IdP manages users.

1. Disable SCIM pushes from the current IdP.
2. After about an hour, switch provisioning mode to "Invite only."
3. Delete the SCIM directory.
4. Turn off Require SSO if it's on, then delete the SSO connection, which can't be undone.
5. Verify the deletion.
6. Set up the new IdP for SSO and provisioning.
7. Re-enable provisioning.

Steps 1, 2, 3 and 7 are done only if applicable. Deleting the connection is therefore Marta's fourth step, after SCIM has stopped managing users.